**Skill chain for Electron Meeting Embed**

The Electron Meeting Embed use case in the partner-built Zoom plugin for Claude defines a skill chain, meaning an ordered list of the plugin's skills to use for the task of embedding Zoom meetings in a desktop Electron app. The chain has two entries:

1. `meeting-sdk/electron`
2. `zoom-oauth`

The Electron Meeting SDK skill is therefore first in the order, and the OAuth skill follows it. The plugin lives in the anthropics/knowledge-work-plugins repository on GitHub.